**Q: New here. What do I install to keep Claude Agent SDK session transcripts in Redis from Python?**

Install the SDK and the Redis client library together:

```bash
pip install claude-agent-sdk redis
```

The `redis` package is `redis-py`, and the reference adapter is built on its `redis.asyncio` client. That adapter is the class `RedisSessionStore` in `redis_session_store.py`, an implementation of `SessionStore`, the SDK's interface for storing transcripts in a backend of your choice.

The pip command doesn't give you the adapter itself. It lives in the SDK repository's `examples/` directory so that the package stays free of heavyweight optional dependencies, and you copy the file into your project. It's reference code, not maintained for production, so validate your copy with `run_session_store_conformance` from `claude_agent_sdk.testing`.